Custom tool calls in a Claude Managed Agents (beta) session are carried out by code that the developer provides. That code needs to know which tool was called and with what input, so those are its two parameters: the name first, then the input as a `serde_json::Value`. In the Rust loop that reads session events as server-sent events (SSE), this developer-written function is named `run_custom_tool` and is invoked as `run_custom_tool(name, input)`.